**Bound, unbound and updated proxy profiles**

`ccr_agent_proxy_profile_bound` records that a Claude Tag Bundle was attached, and `ccr_agent_proxy_profile_unbound` records that one was detached. `ccr_agent_proxy_profile_updated` covers changes to a Bundle's instructions, repositories or plugins. "Proxy profile" is the Activity Feed's name for a Bundle. When the attachment is made with the Claude Tag API (beta, Claude Enterprise only), `ccr_agent_proxy_profile_bound` is the only event recorded.